# Lab exercise: viewing Claude's thinking summary from the `ant` CLI

In this exercise you send a Claude Messages API request to Claude Opus 5.6 from a terminal and examine its `thinking` content blocks, which hold what the API returns of Claude's reasoning.

**Step 1: Send the request.** The `ant messages create` command accepts the request as YAML. The `thinking` key turns on adaptive thinking, where Claude decides when and how much to think, and asks for a summary.

```bash
ant messages create <<'YAML'
model: claude-opus-5-6
max_tokens: 16000
thinking:
  type: adaptive
  display: summarized
messages:
  - role: user
    content: Plan a no-downtime move of a 2 TB orders table.
YAML
```

In the Anthropic Python SDK, the matching argument to `client.messages.create` is `thinking={"type": "adaptive", "display": "summarized"}`. You then loop over `response.content`, reading `block.thinking` for blocks of type `"thinking"` and `block.text` for blocks of type `"text"`.

**Step 2: Read the content array.** Any `thinking` blocks come before the `text` blocks, and their `thinking` field contains a summary.

**Step 3: Delete the `display` line and rerun.** The `thinking` field is now empty, because `"omitted"` is the default on Claude 4.7 and later models and on Claude Mythos Preview. Claude 4.6 and earlier models default to `"summarized"`. An empty block still has to be passed back to the API. The `display` field can be set with either `type: "adaptive"` or `type: "enabled"`.

**Step 4: Ask something trivial.** Replace the prompt with a greeting. Claude Opus 5.6 can skip thinking when a request doesn't need it, and the response then has no `thinking` block at all. Because the first block may be either kind, scripts should pick blocks by `type` and never by position.